**Q: I have a folder on disk with my own Agent Skill in it. How do I get it into the Claude API from Python, and where does the ID come from?**

Upload the directory with `client.skills.create`, letting the SDK's `files_from_dir` helper gather the files. The folder needs a `SKILL.md` at its top level. This example uploads a custom DCF (discounted cash flow) analysis Skill:

```python
from anthropic.lib import files_from_dir

client = anthropic.Anthropic()

dcf_skill = client.skills.create(
    files=files_from_dir("/path/to/dcf_skill"),
)
print(dcf_skill.id)
```

The create response supplies the identifier, which looks like `skill_01AbCdEfGhIjKlMnOpQrStUv`. In later Messages requests, pass `dcf_skill.id` as the `skill_id` of an entry with `"type": "custom"` in the `container` parameter's `skills` list.